**Where the four API routes of the Chat SDK research analyst live**

Four routes make up the API of the research analyst in `managed-agents/chat-sdk`, the quickstart in anthropics/claude-quickstarts that joins Vercel's Chat SDK to Claude Managed Agents: `/api/chat`, `/api/sessions`, `/api/history` and `/api/activity`. They are written without dependence on any one hosting platform, so a deployment mounts `deployedApi()` and serves the chat page statically. The file that gathers these routes into a single platform-neutral core is `src/app.ts`.